A deal team coordinator must circulate a committee paper and asks what kind of file Claude will be told to produce, and whether the firm's own layout can be kept. The ic-memo skill in Anthropic's `anthropics/financial-services` repository answers both questions for investment committee memos.

Its default output is a Word document (.docx) with professional formatting. Markdown is the alternative, meant for quick review. The skill also tells Claude to include tables for financials and returns, "not just prose".

On layout, the skill says to use the firm's standard memo template if the user provides one. The coordinator should therefore supply the template with the request, and could ask for Markdown when the team only wants a quick look at a draft.